`"subagents": {"type": "disabled"}` and `"workflows": {"type": "disabled"}` turn off two features that a `multiagent_20261001` block enables by default in Claude Managed Agents (beta). With both disabled and an advisor enabled, the agent does the work itself and can still consult a second model mid-turn. In the Python SDK:

```python
agent = client.beta.agents.create(
    name="Backend engineer",
    model="claude-sonnet-5-6",
    system="You implement backend features end to end.",
    multiagent={
        "type": "multiagent_20261001",
        "advisor": {"type": "enabled", "model": "claude-opus-5-6"},
        "subagents": {"type": "disabled"},
        "workflows": {"type": "disabled"},
    },
)
```